# Briefing: who prepares what for a Zoom Video SDK React Native project

The Zoom plugin is a partner-built plugin in Anthropic's knowledge-work-plugins repository. Its setup guide for the Zoom Video SDK on React Native assigns work to the backend, the mobile project and the developer's machine.

**Backend.** Before any session is joined, the guide expects a backend endpoint that signs JWTs, or JSON Web Tokens. Its security baseline asks that these tokens be short-lived and tied to a session or user context, and that the server validate incoming session inputs.

**Mobile project.** The Video SDK secret does not belong in the mobile app. The project needs its native Android and iOS prerequisites configured from the package docs, and its React Native version and toolchain must be compatible with the version of the wrapper, the `@zoom/react-native-videosdk` package. Together with the signing endpoint, these two items form the guide's three-part platform baseline.

**Developer's machine.** Command-line Android runs depend on the project knowing where the Android SDK is. The file `android/local.properties` carries that location in `sdk.dir`, and the guide's Windows example is written with an escaped colon and escaped backslashes:

```properties
sdk.dir=C\:\\Users\\<user>\\AppData\\Local\\Android\\Sdk
```

Shell-driven runs also need the environment prepared before `react-native run-android`:

- `ANDROID_HOME` is set.
- `ANDROID_SDK_ROOT` is set.
- `PATH` includes `platform-tools`.